**`max_budget_usd` / `maxBudgetUsd`**

`max_budget_usd` / `maxBudgetUsd` is the option in the Claude Agent SDK (Python and TypeScript) that caps the agent loop's turns based on a spend threshold. A turn is one pass through the loop, in which Claude produces output and the SDK executes any tool calls. It sits alongside `max_turns` / `maxTurns`, which limits by turn count instead. Setting a budget is a good default for production agents.